Permission comes before movement when a Zoom Meeting SDK app wants to steer someone else's camera. An app that lacks control has to ask for it, and sending the request is not the end: the app holds off until a callback confirms the grant. The request itself can fail, which shows up as an `SDKError` different from `SDKERR_SUCCESS`; one possible cause is that the remote user has no Pan-Tilt-Zoom camera. In the Zoom plugin's `video-advanced.md` example, the asking is done by `RequestControlRemoteCamera()` on the `IMeetingCameraHelper`, and it is called only when `CanControlCamera()` has returned false.

```cpp
SDKError err = cameraHelper->RequestControlRemoteCamera();
```